**Troubleshooting questions for Zoom Apps SDK developers**

The answers here come from the gotchas recorded in the zoom-apps-sdk skill, a reference in the partner-built Zoom plugin for Claude (anthropics/knowledge-work-plugins repository). They concern web apps that run inside the Zoom client using `@zoom/appssdk`.

**Why does Zoom show a blank panel with no error?**
A silent blank panel is what Zoom displays when the app's URL is absent from the domain allowlist in Zoom Marketplace. The URL must be added there. The skill also says to add `appssdk.zoom.us` and every CDN domain that the app uses.

**What causes `SyntaxError: redeclaration of non-configurable global property`?**
The SDK's CDN script defines the global `window.zoomSdk`, and the app's own code has declared the same name again.

```javascript
// WRONG
let zoomSdk = null;

// CORRECT
let sdk = window.zoomSdk;
```

Switching to the NPM import, `import zoomSdk from '@zoom/appssdk';`, also resolves it. The conflict applies only to the CDN approach, because the import creates a module-scoped variable.

**Why does a documented SDK method throw an error when called?**
One cause is that the method was never requested. An app can use only the APIs named in `config({ capabilities: [...] })`, and calling an unlisted API throws an error. An app that calls `shareApp()`, for instance, needs `'shareApp'` in that array.

**Does the capabilities rule cover events?**
It does. Event listeners must be listed in the same array. An app that listens for the result of authorization includes `'onAuthorized'` among its capabilities alongside `'authorize'`.